Marisol, an Owner of her clinic network's Claude Enterprise organization, is asked by the scheduling team for a summary that Claude prepares every Monday without anyone's laptop being on. The Primary Owner applied the unified HIPAA configuration yesterday, the Enterprise setting that lets the Business Associate Agreement (BAA) with Anthropic cover several cloud features.

Scheduled tasks in the cloud fit this need, and applying the configuration doesn't turn them on. Order matters. Marisol first turns on unified Claude, which combines chat and Cowork: in Organization settings > Capabilities, with chat and code execution on, she enables **Chat and Cowork unified**. Without that step, cloud tasks created in chat or Cowork fail. She then opens Organization settings > Capabilities > Remote sessions and turns on **Scheduled tasks**, which some organizations see labeled **Routines**. Existing Claude Code routines restart at that moment, so she reviews them beforehand.